**Five mistaken beliefs about Workload Identity Federation, corrected**

Workload Identity Federation (WIF) authenticates workloads to the Claude API by exchanging a JWT from your identity provider (IdP) for a short-lived Anthropic access token.

**"It covers every route to Claude."** The setup applies to workloads that call the Claude API directly. A workload that reaches Claude through a cloud platform's own endpoint authenticates with that platform's credentials. Claude Models on Google Cloud (Anthropic managed) takes Google Cloud credentials.

**"An air-gapped cluster can't take part."** Setup calls for an OIDC-capable provider with a reachable JWKS endpoint, where JWKS is the key set that verifies JWT signatures. For air-gapped clusters, a JWKS document that you paste takes the endpoint's place. The other requirements still hold: you need the admin role in your Anthropic organization, and the workload must be able to get an identity token from the provider.

**"Missing the wizard's test window means starting over."** The Claude Console's **Connect workload** wizard creates the issuer, service account, and federation rule, then waits 15 minutes for your workload to complete a token exchange. The resources remain after the window elapses, and the rule's detail page lets you rerun the test.

**"Only an SDK can do the exchange."** The Anthropic SDK runs the exchange and refresh loop for you, but the underlying HTTP request is open to you for debugging or for a language without SDK support. Its response follows RFC 6749 §5.1.

**"With no static key, security is finished."** Short lifetimes reduce what a leak can cost, yet WIF is only as strong as the IdP signing the JWT. Add the IdP's own workload identity binding, conditional access, and audit logging.